**Recapping a Slack channel from a specific day with Claude Tag**

*Can Claude summarize a channel from just a certain day onward?*

Yes. Put the time window into your message to Claude Tag. In a Slack channel that Claude is in, paste:

```text
@Claude catch me up on this channel since Monday.
```

The words "since Monday" limit the work to a time window, so the summary comes back in a shape you can check. Claude reads the channel history, posts progress in the thread, and puts the recap there as well. This wording asks for a one-off recap, so the summary is returned once. No connections are required, since Claude Tag builds it from Slack history.